# Worked example: restyling a 150-slide deck with Claude for M365

Marta uses PowerPoint on Windows and wants Claude for M365 to restyle a 150-slide training deck that is full of photos and video clips. A deck of 100 to 199 slides falls in the higher-risk band for Claude for M365, where requests should be narrowed. Large pictures and media also make a presentation larger, so she compresses them before asking for large changes.

**She saves a copy first.** Deleting cropped picture areas and discarding editing data cannot be undone.

**She compresses the pictures.** She opens Picture Format, Compress Pictures and clears "Apply only to this picture".

**She compresses the audio and video.** The command is File, Info, Compress Media, which is in PowerPoint on Windows.

**She asks for a few slides at a time.** Her first request in the Claude pane covers slides 1 to 5 instead of the whole deck, and she continues in small groups.

During a later request, PowerPoint stops responding while Claude waits on a step. Marta waits and does not click repeatedly. Claude then reports a timeout, which means Claude reached its wait limit. A timeout ends Claude's wait, but the step can still be running in Office. Marta does three things in order: she waits until PowerPoint responds, saves the presentation, and asks for a smaller step, this time two slides.